**Will a flowchart with hardly any words survive a trip through Claude's PDF support?**

*Our onboarding manual is half arrows and boxes. With OCR tools, everything visual just disappears. Same story here?*

No. Claude's PDF support hands the model two things for every page: an image of the whole page, and the text extracted from that page, supplied alongside it. Your arrows, boxes and layout are in the page image, so you can ask how one step of the flowchart leads to the next, and you can still ask about the written words. All active Claude models, including Claude Opus 5.6 (`claude-opus-5-6`), support PDF processing. Since the feature relies on Claude's vision capabilities, the limitations that apply to other vision tasks apply to these diagrams too.